`"thinking.type.disabled" is not supported for this model` is the 400 text associated with sending `thinking: {type: "disabled"}` or `budget_tokens` to Claude Opus 5.6, Claude Sonnet 5.6 or Claude Opus 5.5 on the Claude API. The repair has two parts: omit `thinking`, and set the depth through `output_config.effort`, whose default on these models is `medium`. This fragment raises the depth above the default:

```json
"output_config": {"effort": "high"}
```